# Design note: minimum versions for a Claude Code policy rollout

Our fleet runs mixed Claude Code versions, and four items in the planned managed settings depend on the client version. "Admin source" below means remote settings, an MDM or OS-level policy, or a managed settings file.

**`enableArtifact` (v2.1.242).** We intend to leave the Artifact tool available, but we cannot guarantee it. A `false` in any admin source, or in a developer's user, project or local settings, switches the tool off, and no source switches it back on.

**`allowedProviders` (v2.1.285).** This key has a dedicated rule for how a list set on the machine combines with a server-managed list. We should not infer its behavior from other list keys, and will read the Scope note in its settings reference entry before deploying lists in both places.

**Login keys (v2.1.299).** `forceLoginOrgUUID` and `forceLoginMethod`, which we set to `"console"` (the other covered value is `"claudeai"`), go in our MDM policy. If the policy or a managed file omits one of them, the remote value applies. Until all clients reach v2.1.299, both keys also go in server-managed settings from claude.ai.

**Skills from MCP servers (v2.1.331).** We want them on, so `disableDirectMcpSkills` is set to `false` in our highest-ranked admin source. Writing that `false` to the HKCU registry would have no effect, since Claude Code ignores it there. A `true` in any admin source turns off skills from MCP servers other than claude.ai connectors, so we will audit lower-ranked sources for one.